One user message, a list of tool definitions, a 4096 token limit and a model name make up a request for tool-based JSON extraction with Claude. In Python, with `client = Anthropic()`, `tools` holding the tool definition and `query` holding the prompt, those four pieces are passed like this:

```python
MODEL_NAME = "claude-haiku-5-5"

response = client.messages.create(
    model=MODEL_NAME,
    max_tokens=4096,
    tools=tools,
    messages=[{"role": "user", "content": query}],
)
```

The April 2024 Claude Cookbook recipe on JSON extraction uses this `client.messages.create` call for its summarization and named entity recognition requests alike.